**Decision Guide: When SciSpace Fits a Task in Claude**

SciSpace is a Claude marketplace plugin that searches 280M+ research papers for literature reviews and then builds evidence tables, with AI columns for methods, results, limitations and datasets. The questions below draw on the claims in its marketplace listing.

**Does the task call for academic sources?** SciSpace is meant for times when the user needs scholarly sources and citations rather than web pages. Its more than 280 million papers consist of peer-reviewed journal articles, conference papers and preprints.

**Is the field covered?** The listing names eight areas: medicine, biology, chemistry, engineering, computer science, physics, social sciences and the humanities.

**Is it the kind of work the plugin was built for?** The stated purposes are literature reviews, systematic reviews and meta-analyses, background research for a thesis, dissertation or grant proposal, and checking what the evidence says on a clinical or scientific question.

**Who is doing the work?** Students, academics, clinicians and R&D teams are the groups for whom the listing calls SciSpace useful.

**Does the task depend on the user's own files or accounts?** SciSpace does not access them. It is read-only and searches its own public index of papers. No sign-in is needed to use it.

**Will the results need checking?** Each result carries a link back to the original paper, which is provided so that the user can verify it.